`docker compose -p "$NEW" up -d mcp-proxy` brings up only the proxy of the second Compose project during a no-gap change to a Claude Enterprise MCP tunnel on one Docker Compose host. `NEW` is the shell variable with that project's name. The full command waits five seconds and prints the proxy's log:

```bash
docker compose -p "$NEW" up -d mcp-proxy && sleep 5 && docker compose -p "$NEW" logs mcp-proxy
```

Hold off on the new tunnel client until the output includes `mcp-proxy listening`.